### Which path syntax does `option.WithJSONSet` expect?

**Question:** Go SDK for Claude. Extra field goes one level down in the body. Slashes, brackets, what?

**Answer:** Use dots. In the Anthropic Go SDK, the first argument of `option.WithJSONSet(path, value)` is an sjson path, the syntax of the `github.com/tidwall/sjson` library. A dot steps into a nested object:

```go
option.WithJSONSet("data.last_name", "Doe")
```

This sets `last_name` to `"Doe"` inside the `data` object of the JSON request body. The field names here are only illustrative. The value doesn't have to be a string either; a map such as `map[string]string{"my": "object"}` works as the second argument. Pass the option on the request, after the params struct, to send an undocumented body field.